**What happens inside a batch when schema compilation is rate limited?**

*Submitting a big batch to the Claude API, each request with a JSON output schema. If compile capacity runs out midway, do those requests fail on the spot?*

They don't fail immediately. Structured outputs compile a JSON output schema before Claude runs, and that step can produce two errors: a 429 `rate_limit_error` with code `schema_compilation_rate_limit_exceeded`, when your organization has used up its share of compile time, or a 529 `overloaded_error`, while the API is busy compiling schemas. For a request in a batch, the API retries it for you.

Those retries last only until the batch expires. Using fewer different schemas is the way to ease the compile-time limit. Some rules and limits differ on Claude 5.5 and earlier models.